**I can't find a way to create an Admin API key for Claude Code analytics. Am I on the wrong kind of account?**

Possibly. The Claude Code Analytics API is part of the Admin API, and access to the Admin API depends on the account type:

- **claude.ai Team plan:** the Admin API isn't available to these organizations.
- **Individual Claude Console account:** it can't create an Admin API key. Set up an organization first, on the Organization settings page at `platform.claude.com/settings/organization` in the Claude Console.
- **Claude Console organization:** if your company has one, you can use the Admin API with that organization.

Check whether your company already has a Console organization, since that gives you a route to the Admin API without setting up a new one.